**Q: Our org blocks Claude Code's nonessential traffic, which also killed the session rating survey. We run our own OpenTelemetry collector and would like those ratings there. Is that possible without reopening feedback traffic to Anthropic?**

Yes. Organizations that block nonessential traffic but capture survey responses through their own OpenTelemetry collector can opt the session quality survey ("How is Claude doing this session?") back in by setting:

```
CLAUDE_CODE_ENABLE_FEEDBACK_SURVEY_FOR_OTEL=1
```

With that in place, the survey logs ratings to your configured collector only. The transcript-share follow-up, which asks whether Anthropic can look at the session transcript, stays disabled, and so does all other Anthropic-bound feedback traffic. The setting is needed because `CLAUDE_CODE_DISABLE_NONESSENTIAL_TRAFFIC` otherwise disables the survey.